Hundreds of restaurants subscribe to a menu-translation service built on Claude. The developer tracks which restaurant caused which request in a side table that she fills in herself, and she prunes it by hand when a restaurant leaves.

User Profiles on Claude Platform are worth evaluating here. A profile can be created, updated and deleted, and requests can be attributed to a profile through the SDKs, with create and attribution code given for each SDK.

She starts at `https://platform.claude.com/docs/en/manage-claude/user-profiles.md` and first reads the linked explanation of who needs User Profiles. If the service reaches Claude through a cloud platform, the rules documented for that particular platform apply. The same set of pages includes an eligibility check, which covers which customers are eligible for zero data retention.